A data engineer wants to load past Claude spending into the company warehouse and plans to begin the backfill in autumn 2025.

The Claude API's beta Get Cost By Dimension endpoint supplies the cost figures, but it doesn't reach back that far. Its required `starting_at` query parameter is the inclusive start of the range, written as a timezone-aware RFC 3339 timestamp, and two limits apply:

- It must be no earlier than 2026-01-01T00:00:00Z.
- On the first page of results, it must fall on a UTC day no more than 456 days before the current UTC day.

```
GET /v1/organizations/analytics/cost?starting_at=2026-01-01T00:00:00Z&ending_at=2026-02-01T00:00:00Z
```

This request covers January 2026, provided that January 1 is still within 456 days of today. A range spans at most 31 days, so the backfill takes several requests.